**Reading HTTP status codes from a Claude API OpenTelemetry destination**

A destination is the OTLP/HTTP endpoint, with its authentication details, where the Claude API delivers OpenTelemetry spans. If the endpoint answers a delivery with an unsuccessful status, the Claude Console marks the destination **Failing** in the **Delivery** column. Hover over that label to read the last error. If the label reads **Disabled** instead, hovering explains why. The status code then tells you where to look.

**Status 401 or 403:** Suspect the authentication header. It is likely wrong, so compare the destination's header with the credentials your endpoint expects.

**Status 404:** Suspect the path. Check both the **OTLP endpoint URL** and the **Traces endpoint URL** for a mistake.

**Redirect (status 3xx):** The endpoint sent the request elsewhere, and the Claude API never follows redirects when delivering spans. Find the URL that the endpoint points to and configure the destination with it.

**Status 408, 429, or 5xx:** Look at the endpoint's own health. It was probably overloaded, limiting the rate of requests, or hitting an error.

**Any other 4xx status:** The endpoint refused the request. The size or format of the request are example reasons.

These groups also differ in what happens next. The API retries a delivery later, a limited number of times, after a 408, 429, or 5xx response. It doesn't retry a 401, 403, or 404, and a 3xx redirect causes it to disable the destination.